Mei runs a small game studio whose build server expects a generated token rather than a fixed key. Her Claude Code plugin needs some way to create that token instead of reading a stored one.

The server expects a JWT, and the plugin-dev toolkit's MCP authentication reference (anthropics/claude-plugins-official) generates JWT tokens dynamically with a headers helper, a script that prints headers as JSON for a Model Context Protocol server:

```bash
#!/bin/bash
# generate-jwt.sh

# Generate JWT (using library or API call)
JWT=$(generate-jwt-token)

echo "{\"Authorization\": \"Bearer $JWT\"}"
```

Mei fills in the generation step with a library or an API call. The MCP configuration then points to the script:

```json
{
  "headersHelper": "${CLAUDE_PLUGIN_ROOT}/scripts/generate-jwt.sh"
}
```